`source: 'settings'` is a plugin marketplace source added in Claude Code 2.1.80. With it, users declare plugin entries inline in settings.json.

```
source: 'settings'
```

The same release added `effort` frontmatter support for skills and slash commands. When a skill or slash command carrying an `effort` value in its frontmatter is invoked, that value overrides the model effort level.